### Why did our Claude Code data sharing end?

*Nobody touched our Claude Code settings, yet our Development Partner Program sharing stopped. The only recent change was EFS on one new workspace. Related?*

Yes, and the link is Human Review. Anthropic Human Review is the review that an Anthropic team does of whatever safety monitoring finds. Turning on Enterprise Frontier Safeguards (EFS) for a Claude Platform workspace switches that review off, whether the workspace is newly created or already existed.

Switching Human Review off reaches beyond that one workspace. It ends Claude Code data sharing in the Development Partner Program for your whole organization. A single EFS workspace is therefore enough to stop the sharing across the organization, including for people who never send a request through that workspace.